**Q: I'm building an approval dialog for MCP sampling. If someone clicks "Deny", I assume the server hangs until my client tells it the user said no. Right?**

That assumption doesn't hold in MCP version `2026-07-28`. With the `InputRequiredResult` pattern, the server is not waiting for a response to its sampling request, which is its request for the client to run an LLM generation. When the user declines, your client does not need to replay the initial call with an error message. The same rule covers errors that occur while handling the request.

The dialog is still worth having, because there SHOULD always be a human in the loop who can deny sampling requests. Note also that Sampling is deprecated as of this version, and new implementations SHOULD NOT adopt it.